**`enable_connector` as a `request_type`**

`enable_connector` is the `request_type` value on an `admin_request_created` activity when a Claude Enterprise member asks for a connector in claude.ai. The Compliance API's Activity Feed lists that member as the actor. One detail is absent: the activity doesn't name the connector being requested. The connectors that current members asked for are listed by `GET /v1/organizations/connector_requests` in the Admin API's beta Connectors API, which organizations with HIPAA readiness enabled can't use.